**Briefing for reviewing attorneys: what `/ip-legal:oss-review` leaves to you**

The oss-review skill in the ip-legal plugin (Anthropic's claude-for-legal GitHub repository) drafts an open source compliance memo for attorney review. Three parts of its instructions determine what reaches the reviewing lawyer and in what state.

**Contested copyleft questions arrive flagged.** Whether a copyleft license's obligations are triggered sometimes depends on a disputed reading. The skill cites the scope of LGPL linking, what counts as "conveying" under GPL-3.0, and AGPL's "interacts over a network." Where the analysis turns on a question like these, Claude is instructed to flag it for attorney review and set out the factors on both sides.

**The memo should show its provenance and routing.** The skill's pre-delivery checklist calls for source tags on citations, labels that show where each one came from. Tags containing `verify`, such as `[model knowledge — verify]`, must not have been stripped. The checklist also requires an approver named according to the practice profile, the configuration that records the team's approval matrix, and a work-product header marking the output.

**The next move is yours.** Each review is to end with a next-steps decision tree built per the `## Outputs` section of the plugin's CLAUDE.md. The defaults are five branches: draft the X, escalate, get more facts, watch and wait, and something else. Claude is told to customize them to what the review just produced, since they are "a starting point, not a lock-in." The skill states the division of labor directly: "The tree is the output; the lawyer picks."